**Added one file, trimmed another. Does plain `ant apply` handle both?** *I created `memory_stores/triage.yaml` and removed a field from an existing environment file.*

Mostly. With no arguments, `ant apply` reconciles every file tracked in the lockfile, `claude-lock.json`, which includes your environment. The new memory store file isn't tracked yet. At a terminal, the command lists untracked resource files under the lockfile's directory and offers to add them. A bare `ant apply --yes` in CI skips a newly added file, so name the directory there: `ant apply --yes .`.

The removed field is cleared on the environment only if the Claude API allows that field to be cleared. A field that the API can't clear keeps its current value, and so does any field you never set.